A doctoral student in linguistics ran the first half of her experiments on one language model and wants to run the second half on the same one, so that her results stay comparable. When she resumes the work, her requests fail, and switching to a newer model would not serve her study.

Her experiments used Claude Opus 4.1. Anthropic announced its retirement on Aug 5, 2026, and requests to the model ID `claude-opus-4-1-20250805` on the Claude API now return an error. For applications that still called it, Anthropic recommended moving to Claude Opus 5.

Researchers have another route. According to Anthropic, they can request ongoing access to the retired Claude Opus 4.1 through its External Researcher Access Program. Access is something to ask for, so the student's next step is to make a request through that program.